The `claude-security --tui` view of the Claude Security plugin has an icon option and several variables that adjust its display:

| Option or variable | Effect |
| --- | --- |
| `--nerd-fonts` | Shows icons, and the terminal must use a Nerd Font |
| `CLAUDE_SECURITY_REDUCED_MOTION=1` | Shows less motion |
| `NO_COLOR=1` | Shows no color |
| `FORCE_COLOR=1`, `2` or `3` | Uses 16 colors, 256 colors or full color |
| `LC_ALL=C` | Uses only ASCII characters |